**Where do sample inputs go in a Messages API tool definition? Inside the schema?**

Outside it. In the Claude Messages API, `input_examples` is a sibling of `name`, `description` and `input_schema` at the top level of the tool definition. Here is a `get_weather` tool as a Python dictionary for the `tools` list:

```python
{
    "name": "get_weather",
    "description": "Get the current weather in a given location",
    "input_schema": {
        "type": "object",
        "properties": {
            "location": {"type": "string"},
            "unit": {"type": "string", "enum": ["celsius", "fahrenheit"]},
        },
        "required": ["location"],
    },
    "input_examples": [
        {"location": "San Francisco, CA", "unit": "fahrenheit"},
        {"location": "Tokyo, Japan", "unit": "celsius"},
        {"location": "New York, NY"},
    ],
}
```

Only `location` is required, and `unit` is optional. The first two examples supply both fields, while the New York example leaves `unit` out and remains valid. The schema is shortened here, so give each parameter a description in a real tool.